**Q: For a long brief, I figure the claude-for-legal drafting skill spot-checks a sample of the citations. Correct?**

No. The brief-section-drafter skill in Anthropic's claude-for-legal repository requires a cite-check to be exhaustive, not selective, whether Claude, another skill or a reviewer runs it. The check has two passes. The first is extraction: read the whole document, list every citation, and report the count as "Found [N] citations." That list covers cases, statutes, regulations, record cites and secondary authority. The second pass checks each listed citation against its source. On sampling, the skill's instruction is short: "Don't sample. Don't stop when you get tired."